A chief information security officer (CISO) has AI trials that never leave the test environment, and a security department she also wants to modernize.

PwC's Claude Native Cybersecurity offering addresses those two problems, which CISOs raise together, according to Anthropic's May 21, 2026 article on its cybersecurity partners. It has two parts.

Secure AI Adoption moves enterprises from sandbox to production in weeks rather than quarters, with the deployment, governance, and audit evidence that help the CISO and CRO bring innovation to their teams. Scaled Frontier Defense integrates agentic reasoning powered by Claude Opus into existing vulnerability management, detection, security engineering, and GRC (governance, risk and compliance) workflows, enabling autonomous execution within defined guardrails and auditability.

The first part fits her stalled trials, and the second fits her modernization goal.